# Worked example: reading four session-failure alerts in a Claude Code self-hosted environment

Suppose a team runs Claude Code cloud sessions on its own hosts through a self-hosted environment, which is in public beta on Team and Enterprise plans. An orchestrator calls the `spawn-runner` hook to start runners, and the runners execute the sessions. The team loaded the sample Prometheus rules unchanged. These illustrative readings show what fires, assuming each expression's value holds for the rule's `for` period.

**Five `spawn-runner` hook failures on one pod in five minutes.** Five exceeds three, so the warning `ClaudeOrchestratorSpawnHookFailing` (`for: 5m`) fires.

```
sum by (pod) (increase(claude_code_self_hosted_orchestrator_spawn_hooks_total{result!="ok"}[5m])) > 3
```

**Two sessions blocked from spawning on a recently connected orchestrator.** Any value above zero triggers the critical `ClaudeOrchestratorCircuitBroken` (`for: 1m`). Someone reads each session's error in the **Activity** tab, fixes the cause, and selects **Retry**.

```
max by (namespace) (claude_code_self_hosted_orchestrator_queue_circuit_broken_sessions and on (instance) max_over_time(claude_code_self_hosted_orchestrator_connected[2m]) == 1) > 0
```

**Six init errors across the namespace in ten minutes.** The warning `ClaudeRunnerInitErrorsHigh` (`for: 5m`) fires. These sessions failed before init, so the candidates are the checkout hook, git, a token, or a pre-init crash.

```
sum by (namespace) (increase(claude_code_self_hosted_runner_session_init_errors_total[10m])) > 3
```

**Two SessionStart hook errors in ten minutes.** The warning `ClaudeRunnerSessionStartHookErrors` (`for: 5m`), which detects failing SessionStart hooks, stays quiet because two is under its threshold.

```
sum by (namespace) (increase(claude_code_self_hosted_runner_session_start_hook_errors_total[10m])) > 3
```